**Q: Where does the ordering key that my MCP App server generates end up after the tool call?**

It goes into the conversation transcript. When Claude calls an MCP App tool, the tool result is stored in the transcript, and `structuredContent`, the typed JSON payload slot of an MCP tool result, is part of that result. If your server puts the supersession key there, meaning the `{createdAt, seq}` pair that ranks widget copies so only the newest stays active, the key is written into the transcript at the moment of the call. The value is minted during the call itself, unlike a client-side mount timestamp, which doesn't reflect tool-call order.